A coding agent attaches a one-turn note such as "About 40,000 tokens remain" after each tool round. Its developer regenerates old notes with the latest count on every request, and 400 errors have started appearing.

On the Claude API, such a note is a turn-scoped system message: a `role: "system"` message with `clear_at: "next_user_message"`, in beta behind the `mid-conversation-system-clear-at-2026-08-21` header. After a later user message exists, the note is cleared, meaning the model no longer receives its text. It still belongs to the history, though. Resend it verbatim: keep it in the array, keep its `clear_at` value, and never rebuild it from a fresh token count or timestamp.

On models with preserved thinking, any of those edits makes every later thinking block fail the prefix check, and the request can get a 400 error. Store each note as sent, and append a new note for the new count.